**Does Claude Code's dangerous `rm` check see paths built from variables?**

*I assumed it only matched literal paths, so a removal through a shell variable would slip past.*

Some variable-based removals are flagged. Claude Code 2.1.281 (September 23, 2026) extended the dangerous-rm check to three more kinds of target:

- a shell variable followed by a top-level directory name
- a variable derived from the working directory
- a backslash-only target

That release also changed the dangerous `rm` prompt in auto mode and under `--dangerously-skip-permissions`. It waited 2 minutes for an answer, then denied the command with a rewrite hint so that unattended sessions kept going. Setting `CLAUDE_CODE_DISABLE_DANGEROUS_RM_TIMEOUT=1` turned that timeout off.